Time outside the model is the share of a Claude API task's wall-clock time that the model's responses do not account for. It includes tool execution, the network, queues, a compaction, a rate-limit retry and the application's own processing. Cutting it is one of five ways to shorten a task, alongside fewer calls, a shorter time to first token (the delay before a response starts), fewer output tokens and faster output.